The 1M-token context window of Claude Sonnet 5.6 translates to roughly 555k words, or about 2.5M Unicode characters. Those estimates apply to the current tokenizer, the component that splits text into tokens, which was introduced with Claude Opus 4.7. Models that came before that tokenizer pack more text into each token and fit about 750k words in 1M tokens.